In Anthropic's product-management plugin, the write-spec skill recommends two ways of drawing boundaries inside a spec to prevent scope creep. One is to write explicit non-goals, the things deliberately out of scope, in every spec. The other is to separate "v1" from "v2" clearly. The skill holds that non-goals are as important as goals, and its stated reason is that they prevent scope creep during implementation.